Knitting patterns are generated by a craft site's Go service, and its developer wants `claude-sonnet-5-6` to do the writing with `claude-opus-5-6` advising. Filling in the request, she finds two places to put a model name and is unsure which goes where.

A request using the Claude API's advisor tool (beta) has two `Model` fields. The one on `anthropic.BetaMessageNewParams` selects the executor, the top-level model. The one on `anthropic.BetaAdvisorTool20260301Param` selects the advisor.

```go
response, err := client.Beta.Messages.New(ctx, anthropic.BetaMessageNewParams{
    Model:     "claude-sonnet-5-6", // executor
    MaxTokens: 4096,
    Tools: []anthropic.BetaToolUnionParam{
        {OfAdvisorTool20260301: &anthropic.BetaAdvisorTool20260301Param{
            Model: "claude-opus-5-6", // advisor
        }},
    },
    Messages: []anthropic.BetaMessageParam{ /* ... */ },
    Betas:    []anthropic.AnthropicBeta{anthropic.AnthropicBetaAdvisorTool2026_03_01},
})
```

Placement matters, because the advisor must be >= the executor; otherwise the API answers with a 400. The tool is server-side and needs no `tool_result` from her code.